**Validating shell requests without rejecting valid ones**

A validator that refuses every shell request from Claude lacking a command string is slightly too strict. Ordinarily the string must be there, as in `{"command": "ls -la *.py"}`, where it tells the application what to execute. The requirement lifts when Claude instead sets the optional `restart` field to ask for a new session. So in the Claude API bash tool (`bash_20250124`), `command` is mandatory unless `restart` is in use.